**Claude drafts the intranet page but can't publish it**

A communications specialist writes staff announcements with Claude in Claude Desktop, then copies each one into SharePoint herself. She would also like Claude's help with the team's SharePoint lists and with links for sharing. Her agency uses Claude for Government.

Release 2026.12.09.1 added two items to the **Microsoft 365** card under **Config > Integrations**: **SharePoint lists and page publishing**, and **Sharing links**. Both are off by default, so nothing changes for her until they are enabled.

Her administrator opens **Config > Integrations**, finds the **Microsoft 365** card, and turns on the items that the team needs. The specialist then checks her app version. Claude Desktop 18.57950 and earlier versions don't have these tools, so on such a version she has to update before the settings make a difference.